Cinema managers report broken equipment through a .NET app, and its developer wants `claude-opus-5-6` to return the screen name and an urgent flag as JSON. He knows the shape but is unsure how a string, a nested object, an array and a boolean can share one dictionary.

For structured outputs on the Claude API, where the response follows a JSON schema, the Claude C# SDK's `JsonOutputFormat` has a `Schema` filled with a `Dictionary<string, JsonElement>`. Each value passes through `JsonSerializer.SerializeToElement(...)` from `System.Text.Json`. `["type"]` gets the string `"object"`, `["properties"]` an anonymous object, `["required"]` a string array and `["additionalProperties"]` the value `false`.

```csharp
OutputConfig = new OutputConfig
{
    Format = new JsonOutputFormat
    {
        Schema = new Dictionary<string, JsonElement>
        {
            ["type"] = JsonSerializer.SerializeToElement("object"),
            ["properties"] = JsonSerializer.SerializeToElement(new
            {
                screen = new { type = "string" },
                urgent = new { type = "boolean" },
            }),
            ["required"] = JsonSerializer.SerializeToElement(
                new[] { "screen", "urgent" }),
            ["additionalProperties"] = JsonSerializer.SerializeToElement(false),
        },
    },
},
```

This block belongs inside `MessageCreateParams`.